After a quarterly review, Diego, an operations lead, notices that everyone agreed with the report's suggestions and nobody acted on them. The suggestions named no person and no deadline.

The executive-briefing skill in Anthropic's claude-agent-sdk-demos repository, an instruction file that turns research findings into executive-ready briefings, builds those missing pieces into its one-page template. In the Recommended Actions section, every entry is a numbered item with three parts: the action, the owner and the timeline.

```
1. [Action] - [Owner] - [Timeline]
2. [Action] - [Owner] - [Timeline]
3. [Action] - [Owner] - [Timeline]
```

The template shows three such lines, with the parts separated by hyphens. This matches the skill's style guideline to include clear next steps with owners. In a briefing in this format, Diego can read any one line and see what is to be done, who does it and when.